Marek, a web developer at a travel booking company, opens a tag setup that many people have edited over the years. Plenty of it looks abandoned, but he is wary of deleting items by guesswork.

The `gtm-cleanup` skill is meant for this job. It belongs to Google Tag Manager Skills by PaidSync.ai, PaidSync's plugin in the Claude marketplace. As PaidSync describes it, the skill identifies what a Google Tag Manager container no longer needs and then plans a safe cleanup. The items it covers include paused tags, Universal Analytics tags, triggers and variables that nothing uses, built-in variables left unused, and duplicate tags.

Marek can run the plugin on his container export or live through the bundled PaidSync connector. PaidSync says the skills request approval before any change, so removals would come to him for a decision first.